`CanAddRef()`, `AddRef()` and `Release()` are the reference counting methods on raw data objects in the Zoom Video SDK for Linux, for example the `YUVRawDataI420` video frames passed to `onRawDataFrameReceived`. The Zoom plugin's video-sdk/linux skill uses them for asynchronous processing: test `data->CanAddRef()`, call `data->AddRef()` before the data is queued, and call `data->Release()` when processing is done.

```cpp
// Reference counting for async use
if (data->CanAddRef()) {
    data->AddRef();
    // Queue for processing
    data->Release(); // When done
}
```